Managing campaigns, searching for leads and analyzing performance by means of natural conversation is what the Claude marketplace listing for the lemlist plugin says users can do. The campaigns meant here are lemlist campaigns. All three tasks are described on that claude.com page as handled the same way, through conversation.